A municipal planning office has Claude draft a traffic impact study, and the web portal needs a badge showing whether the draft has passed review. The study runs as an outcome in Claude Managed Agents (beta): the client states what "done" looks like in a rubric, and a separate grader scores each iteration of the agent's work.

The portal can learn the verdict in two ways. It can watch the session's event stream for `span.outcome_evaluation_end`, which the grader emits after finishing one iteration and which carries a `result` such as `satisfied` or `needs_revision`. It can also poll by retrieving the session and reading its `outcome_evaluations` field. The stream suits a page that stays connected during the run, while polling suits a portal that checks only when a planner opens the study. A `needs_revision` result means that the agent starts another iteration.